**Failing a CI job when a Claude Code plugin doesn't load**

A pipeline that runs `claude -p` may need to stop when a plugin is missing from the session, whether a dependency version went unsatisfied or a `--plugin-dir` value pointed to a missing path or an invalid archive. Claude Code records such load-time problems in the `system/init` event of its `stream-json` output, in an array called `plugin_errors` whose entries have `plugin`, `type`, and `message`. The key is absent from an error-free run. Successful loads appear in a separate `plugins` array, with a `name` and `path` per plugin.